**Are older Opus and Sonnet versions left out of automatic compaction?**

*We still run Claude Opus 4.6 and Claude Sonnet 4.6 directly on the Claude API. I figured token-triggered summarizing was only for the newest generation.*

Both of your models qualify. On the Claude API, Messages API threshold compaction, the beta feature that summarizes older context at a token trigger, covers these models:

- Claude Fable 5.2, 5.1 and 5
- Claude Mythos 5.2, 5.1, 5 and Claude Mythos Preview
- Claude Opus 5.6, 5.5, 5, 4.8, 4.7 and 4.6
- Claude Sonnet 5.6, 5.5, 5 and 4.6
- Claude Haiku 5.5

This list is specific to the Claude API. Other platforms have their own, and Amazon Bedrock, for example, lists neither Claude Opus 4.6 nor Claude Sonnet 4.6.